**Q: More agents means faster results, right? I was planning to bump my Claude Code team from three teammates to five by default.**

That assumption doesn't hold in general. Three focused teammates often outperform five scattered ones, so a larger default can work against you. Scale a Claude Code agent team up only when the work benefits from having teammates working simultaneously.

Agent teams are the experimental feature, off unless `CLAUDE_CODE_EXPERIMENTAL_AGENT_TEAMS=1` is set, where a lead session coordinates several Claude Code instances known as teammates. Each added teammate consumes tokens in its own context window and brings more coordination overhead. Before growing the team, check whether the extra teammates would have pieces of work that can run at the same time as the others.